**Questions and answers: which credential does a Claude Admin API job need?**

*Our nightly job reads usage and cost. Does it need an OAuth token?*

Those endpoints are not marked OAuth-only. Usage and cost analytics is a beta resource made of two lists, `/v1/organizations/analytics/usage` and `/v1/organizations/analytics/cost`. In the Python SDK they are `client.beta.organization.analytics.usage.list` and `client.beta.organization.analytics.cost.list`; in the `ant` CLI they are `ant beta:organization:analytics:usage list` and `ant beta:organization:analytics:cost list`.

*We want the same job to list service accounts. What changes?*

The credential changes. Service accounts (`/v1/organizations/service_accounts`), federation issuers (`/v1/organizations/federation_issuers`) and federation rules (`/v1/organizations/federation_rules`) reject API keys, Admin API keys included. Issuers and rules belong to workload identity federation (WIF), which lets an automated workload exchange an identity token for access. All three resources need an `org:admin` OAuth token, sent as `authorization: Bearer`.

*Does the Python SDK relax that rule?*

It does not. `client.beta.organization.service_accounts`, `client.beta.organization.federation.issuers` and `client.beta.organization.federation.rules` each offer `create`, `list` and `archive`, and each requires the `org:admin` bearer token.

*And the CLI?*

The same rule applies. These commands accept `create`, `list` or `archive` and need the token:

```bash
ant beta:organization:service-accounts list
ant beta:organization:federation:issuers list
ant beta:organization:federation:rules list
```

*We exported the token and the calls are still rejected. Why?*

Check for a leftover key. The SDK and the CLI read an API key from `ANTHROPIC_API_KEY` and an OAuth token from `ANTHROPIC_AUTH_TOKEN`, and when both variables are set they use the API key. Interactive tokens are also short-lived, so a 401 can mean that the token must be exported again.